To avoid acting twice on one alert, a surf-forecast app ignores any message from Anthropic that resembles another from the past ten minutes. The rule is fragile: it can let a repeat through or swallow a new alert.

Organization webhooks (beta, Claude API) supply an exact key for this. An endpoint might receive the same event more than once, and every copy carries the same event `id`. That value also travels in the `webhook-id` header, so the receiver can read it from either place.

The replacement logic is short. Verify the delivery's signature, look up the `webhook-id` value in a table of handled events, and skip the work if it is already there. Still answer the repeat with a `2xx` status, since any other response counts as a failed attempt. Avoid matching on event type, because `external_storage.failed` can legitimately arrive twice in a row.